`/product-legal:customize` is the command for the customize skill in the product-legal (Product Counsel) plugin, part of Anthropic's GitHub repository anthropics/claude-for-legal. It guides a user through changing one thing in their product counsel practice profile, the stored configuration that the plugin's first-run cold-start interview creates. Adjustable items include risk calibration, escalation contacts, the launch review framework, marketing claims posture and matter workspace paths. The user does not have to re-run the whole cold-start interview or hand-edit YAML.